Commercial bar prep courses carry the full curriculum, and nobody can predict what the bar exam will ask, so students should study everything. Those two points mark the stated limits of `/law-student:bar-prep-questions`, a skill in the law-student plugin of Anthropic's claude-for-legal GitHub repository: it presents its practice questions as a supplement to a prep course, not a substitute, and makes no forecast of the exam.